Marcus, a commercial litigator, wants to prepare deposition outlines with Claude. He fears opposing counsel could demand the outlines by arguing that typing case details into an AI tool gave up their protection.

Anthropic's June 2026 guidance on Claude for legal work reports four decisions on this point: *Warner v. Gilbarco* (E.D. Mich.), *Morgan v. V2X* (D. Colo.), *Tate Group Automotive v. Legacy Automotive Capital* (Tex. Bus. Ct.), and *Assini v. Hayward* (N.Y. Sup. Ct.). Each held that AI-assisted litigation preparation is protected work product, the protection for material prepared in anticipation of litigation, and that disclosing inputs to an AI tool does not, by itself, waive it.

Marcus should note the limits. None of these are appellate decisions, the law is moving quickly, and courts in other jurisdictions may see it differently. Anthropic's account is not legal advice, and it encourages discussing deployment decisions with one's own counsel.